"Do we have to rewrite our stream parser?" asks a developer whose homework-feedback app shows replies word by word and sometimes submits very long essays. The app already works against the Claude API, and the team plans to route it through Google Cloud.

No rewrite is needed. On Claude Models on Google Cloud (Anthropic managed), streaming works as it does on the Claude API. The request body, the response, and the `anthropic-version` and `anthropic-beta` headers match as well. What differs is how a request is addressed and authorized: the base URL, a Google Bearer token, and the workspace ID in the URL.

The long essays do deserve a check, because request size is the one exception. Messages requests and Token Counting requests have a lower size limit on this offering. The figure is listed under Request size limits in the API overview, so compare the app's largest requests with it.